**Q: Our finance team hasn't given us a number yet. My understanding is that `/campaign-plan` in Anthropic's Marketing plugin still works without a budget. Is that correct?**

A: Yes, that is correct. In the campaign-plan skill of Anthropic's Marketing plugin, the budget range is an optional input, and it can be an approximate budget or a budget tier. When the user gives none, the skill tells Claude to generate a channel-agnostic plan and to note where budget allocation would matter.

Two parts of the campaign brief depend on having a figure. The Budget Allocation section appears only if a budget was provided, and the same condition applies to the allocation suggested for each recommended channel.